Just-in-time (JIT) provisioning in Claude Enterprise creates a member on first sign-in, but used alone it does not sync groups from the company directory. Admins who rely only on JIT create groups by hand and maintain them by hand. The other provisioning path, directory sync (SCIM), is the one that carries group memberships over from the directory.